Nearly every finished job in a 3D printing service's assistant comes back with a 404. Slicing and stress checks run for many minutes as async tool calls, and the conversation lives on a message thread.

Threads on the Claude Messages API are short-lived, so a call that runs for minutes can outlive its thread. The request with the late result, the outcome sent after the call's first result, then returns a 404 error. When that would happen to most late results, send the conversation without `thread`.

A second case calls for the same choice. If the service uses compaction at a token threshold and a call is still running at a `compaction` block, the conversation should also go without `thread`. Opening a new thread from the summary doesn't help: a late result on a thread that starts at a `compaction` block is expected to return `thread_not_found`, a 404 error.